Dana runs a small plumbing supply counter and has just agreed on which items need restocking. She worries that an assistant might now order stock and email her suppliers while she is busy with customers.

The inventory-planner skill in Anthropic's Small Business plugin, in the GitHub repository anthropics/knowledge-work-plugins, addresses this in its PO drafting reference, `po_drafting.md`. That reference covers turning an approved buy list, meaning the items to restock, into two kinds of document: purchase orders (POs) and vendor emails. It places a gate in front of both and tells Claude that neither happens without the owner's explicit yes.

Two reasons are given. A purchase order commits the owner's money, and a vendor email goes out under the owner's name. So even with the list approved, Claude is to ask Dana first and wait for her yes.